The header of the Operations Command Center, the dashboard from the morning-plant-pulse skill in Anthropic's Claude for Manufacturing plugin, shows the site, an "Updated" time, a "data as of" time, the production day and the day-start time:

```
<Site>: Operations Command Center
Fairview Plant · Updated Sep 1, 2026 04:12 · data as of Sep 1, 2026 03:52
Production day: Aug 31, 2026 · day starts 07:00
```

"Updated" is the publish time of the run; a fallback page, offered in the conversation, says "Generated." there instead. Production day and day boundary always appear, since a third shift crossing midnight changes which day owns a number.